Marcus, a junior attorney in his first month on an AI governance team, is told to watch for the written rules falling behind reality. He asks what that looks like in an actual file.

The policy-monitor skill in Anthropic's claude-for-legal repository (ai-governance-legal plugin) illustrates this policy drift with three situations. In the first, an AI impact assessment approves a new AI use case with a human-oversight condition. In the second, a vendor AI agreement permits data processing that the policy doesn't mention. In the third, a triage result, which is the outcome of classifying a use case, marks a new category of deployment as conditional with a disclosure requirement. In each one the policy, as the skill puts it, "sits there unchanged." Marcus therefore has three kinds of document to compare with the policy text: assessments, vendor agreements and triage results.